Blind spots of `updated_at_gte`, the Admin API filter that lists Claude Academy enrollments (members' course records) changed since a given time, come in two kinds. Removals are silent: an enrollment that leaves the list, as happens when a member leaves the organization or deletes their Claude Academy data, isn't reported. Some changes are uncertain: the filter might not return an enrollment when its member rejoins the organization, or when an email address or a course title changes. The endpoint is for Claude Enterprise organizations without HIPAA readiness enabled.